Mariana runs internal tooling at a logistics company on Claude Enterprise. Her script uploads a zipped folder of plugins for a trial check, and she wants its failure handling to cover everything the call can throw back.

The call she is using is Validate Plugin Marketplace Archive in the Plugins API, `POST /v1/organizations/plugin_marketplaces/validate_archive`, which tests whether a marketplace `.zip` would synchronize into claude.ai without connecting or storing it. Two error codes are specific to it: `unsupported_charset`, with HTTP 400, and `sandbox_egress_restricted`, with HTTP 403. Like any method, it can also return the general HTTP errors, so her handler needs a branch for each named code plus a fallback for the rest.

The Plugins API serves Claude Enterprise organizations only. Claude Platform (Claude Console) organizations and organizations with HIPAA readiness enabled cannot use it.